Before recommending a tool to her students, a bootcamp instructor named Hana wants to know which kinds of weaknesses its automated check actually looks for. She is asking about the `/security-review` command in Claude Code, which Anthropic introduced on August 6, 2025. The command uses a specialized security-focused prompt that checks for common vulnerability patterns. Anthropic lists five among them: SQL injection risks, cross-site scripting (XSS) vulnerabilities, authentication and authorization flaws, insecure data handling, and dependency vulnerabilities. The list is introduced with the word "including," so these five are named examples of what the prompt checks. Hana can tell her class that a student project with database queries, user-supplied page content, a login system and third-party packages touches several of the named categories.